Claude Docs lets a user write a document together with Claude and with their team, and keep that document up to date as it changes. Anthropic described it in the Claude changelog on September 16, 2026, alongside Claude Design and Claude Slides. A document can be requested in any conversation or from the Artifacts tab, and the Docs template was announced as a beta on paid plans.